Among the gotchas documented for the build-agent skill in Anthropic's Small Business plugin is skipping the test run. Claude is told to run a new skill against the case the owner walked through by hand and to show both results. An owner who hasn't seen the skill reproduce a known-good answer will check its output manually every time, which saves nothing, and will eventually stop running it. When the skill flags an extra item, asking whether the owner skipped it deliberately is how the skill gets a rule it was missing.